**Q: I've always used Dynamic Client Registration for OAuth clients. Is that still what my identity provider needs if Claude is going to sign users in to my MCP server?**

Dynamic Client Registration still works with Claude, but it is the older method and is deprecated in the MCP specification. The recommended way for an identity provider to recognize apps like Claude is Client ID Metadata Documents (CIMD), so ideally your provider supports that. Before you start building an OAuth MCP server, check your identity provider, the service that manages your users' accounts, against the requirements in Claude's authentication guide to confirm that it works with Claude.